**Rolling back self-hosted Managed Agents: `cma-server` not found?**

*We're rolling our self-hosted Claude Managed Agents install back to an older release, and my commands use `cma-server` and `cma-server-admin`. Did those names always exist?*

No. Older releases use the name `cma-onprem`, and commands in a rollback have to use the names of the release that you're going back to. Two cutoffs matter:

- On 0.15.0 or earlier, the Docker Compose service that later releases call `cma-server` is named `cma-onprem`.
- On 0.14.0 or earlier, the command that later releases call `cma-server-admin` is named `cma-onprem-admin`.

The cutoffs are one release apart. A rollback to 0.15.0 needs the old Compose service name, and a rollback to 0.14.0 or earlier needs the old admin command name as well.